**Fast mode and batch mode in Zoom AI Services Scribe compared**

Zoom AI Services Scribe can be called in fast mode or in batch mode, as described by the Scribe Transcription Pipeline use case in the partner-built Zoom plugin for Claude (GitHub repository anthropics/knowledge-work-plugins). The two modes differ in the input they are meant for and in the endpoint they use.

| | Fast mode | Batch mode |
|---|---|---|
| Input | One short file | Long recordings or many files |
| Endpoint | `POST /aiservices/scribe/transcribe` | `POST /aiservices/scribe/jobs` |

Fast mode applies when an immediate response is needed. Batch mode is instead monitored, either with polling or with webhook notifications.

The use case names three kinds of work that suit Scribe in general. One is a single uploaded file that should be transcribed immediately; when that file is short, it meets the conditions given for fast mode. Another is S3 archive transcription in the background, and an archive of many files or long recordings meets the conditions given for batch mode. The third is post-processing exported media files into searchable transcript data, where the length and number of the files point to one mode or the other.

Monitoring a batch job through webhook notifications brings in a warning from the same use case. It lists, as a common failure point, webhook signature verification that is implemented after JSON parsing when it should be performed on the raw request body.